Before any request arrives, Claude already holds a small amount of text about every Agent Skill available to it on Claude Platform. That text runs to roughly 100 tokens for each Skill, and it is loaded at startup in every case. It consists of two values taken from the Skill's YAML frontmatter, `name` and `description`. In the three-level loading scheme that Skills follow, this always-present portion is called Level 1, or Metadata.